**Q: One of the setup tokens on our archived MCP tunnel refused to revoke during a compromise response (Claude Enterprise). Where does that get escalated?**

It goes to your Anthropic account team. They are the contact for reporting a compromised MCP tunnel, and any revoke that failed belongs in that report.

Internally, the path is short. Archiving a tunnel doesn't revoke its tokens, so the Owner revokes each one under **Setup tokens** and **Connect tokens** on the archived tunnel's page (a step that's skipped if the banner said "This is a beta tunnel"). When a revoke fails, the Owner tells the engineer who runs the stack. Notifying the account team is the first step of reporting and investigating the incident, ahead of rotating OAuth tokens and secrets and reviewing the logs.